`xhigh` and `max` are effort levels at which Claude Sonnet 5.5 produces much longer thinking and replies, so they should be reserved for work where a quality gain has been measured. Neither level accepts `between_tools`, the thinking setting that runs the model without up-front thinking, which means up-front thinking can't be turned off there. The setting that these levels reject looks like this:

```json
{"thinking": {"type": "between_tools"}}
```